Re-explaining your research to Claude, tracking new papers, and judging whether a newly released model helps your work each have a matching build project in one Claude Academy course. For the first, you set up a workspace in which Claude already knows your research. For the second, you create an agent that finds fresh papers in your field and reports weekly. For the third, you assemble a benchmark of five tasks. The course is AI Fluency for Scientists, currently in beta.